A game studio's tools lead, Marek, opened Claude Code on Amazon Bedrock one morning and found it running an older model than he expected. Nothing had crashed and he had changed no settings, so he suspected a bug.

The behavior is intended. When Claude Code's built-in default model for Amazon Bedrock is unavailable, Claude Code falls back at startup to an earlier or lower-tier model. The session still starts, but Marek did not choose the model his team ends up on.

Pinning gives him that choice. He sets an `ANTHROPIC_DEFAULT_*_MODEL` environment variable to a specific Amazon Bedrock model ID:

```bash
export ANTHROPIC_DEFAULT_OPUS_MODEL='us.anthropic.claude-opus-4-8'
```

The `opus` alias now resolves to that exact ID. When the studio is ready for a newer model, Marek changes the value, so the timing of the move is in his hands.